**Q: I've been going through Loomi Connect for our site search team and noticed tools with "discovery" in the name. Which of those "get" tools does it include, and is there one for autosuggest?**

There is one for autosuggest: `get_autosuggest_results`. Loomi Connect, Bloomreach's plugin in the Claude marketplace, also includes these tools:

- `get_discovery_api_requests`
- `get_discovery_brand_performance`
- `get_discovery_category_performance`
- `get_discovery_category_performance_table`
- `get_discovery_experiment_report`
- `get_discovery_media_rule`
- `get_discovery_multi_slot_customizations`

On the Bloomreach Search side, the plugin's read access covers merchandising, catalogs, categories, and performance data. Claude sees only what the signed-in Bloomreach user's existing permissions allow.